Packing a lot of data into `requestState` can stop a form from reaching the person in a Claude chat conversation, even when the form itself is small. Claude measures the `input_required` result with that state included, and once it is too large the request may be cancelled unseen or the tool call may fail. The threshold to stay below is 32 KiB, the size limit on one result in MCP elicitation, the specification 2026-07-28 feature through which a remote MCP server requests input.